During a charity auction, a bidding-desk assistant shows two flaws in its first attempt at shortening history. It goes quiet while the summary is being written, and afterwards the exact wording of the last few bids is gone.

Both come from the basic loop of compaction on demand, a beta feature of the Claude API in which the app requests a summary of the conversation and swaps it in. That loop summarizes everything while the application waits. Two options change it. Keeping recent turns limits the summary to the older turns, so the latest ones reach Claude word for word. Compacting in the background lets the request run while work continues, and the app swaps the block in when it arrives. The options can be combined, which fixes both flaws. An app that sends thinking blocks back on a model with preserved thinking must also meet the conditions that keep that thinking valid.